For a quarterly review, an operations analyst wrote a loop that requests Claude skill usage one day at a time, ninety calls in all, and merges the results in a spreadsheet. The Claude API's Get Skill Usage endpoint (beta; Claude Enterprise plan, API key with the `read:analytics` scope) can aggregate the range itself. Sending `starting_date` starts a date range and enables rollup mode, which returns one row per entity aggregated over the whole range.

```
GET /v1/organizations/analytics/skills?starting_date=2026-01-01&ending_date=2026-04-01
```

`starting_date` is a UTC date in YYYY-MM-DD format. It is inclusive, so 1 January is counted, and it can be no earlier than 2026-01-01. The `ending_date` is exclusive, so this range stops after 31 March. The analyst removes the single-day `date` parameter, because a request uses `starting_date` or `date`, not both.